`items` is the read-only attribute list in which the `anthropic_beta_claude_tag_bundle_targets` data source of the Anthropic Terraform provider (public beta) returns its results. Each entry describes one Bundle Target, meaning one attachment of a Bundle to a Slack channel or Slack workspace. An entry has five read-only attributes, all of type String: `created_at`, which is the time the Bundle was attached, plus `id`, `slack_channel_id`, `slack_workspace_id` and `type`.

```hcl
data "anthropic_beta_claude_tag_bundle_targets" "example" {
  bundle_id = "capp_..."
}

output "targets" {
  value = data.anthropic_beta_claude_tag_bundle_targets.example.items
}
```